Chloé designs the settings screen of a desktop coding tool that sandboxes commands on Windows. She is adding a toggle for reaching local servers and has to decide what the help text and the failure message should say.

Her tool embeds Anthropic Sandbox Runtime (srt), where that toggle corresponds to `network.allowLocalBinding` and Windows support is alpha. The srt README gives embedders two pieces of advice. First, say at the place where the setting is offered that two applications needing different values cannot share a machine, since the loopback mode is machine-wide. Second, treat the `wfp_loopback_mismatch` error as "the machine is installed the other way", not as a broken install.

So Chloé puts the sharing limit next to the toggle, and her failure message describes a mode difference rather than a damaged installation.